**What happens to a channel's plugins when its Claude Tag Terraform resource is destroyed?**

They aren't anywhere in my HCL, so I assumed Terraform leaves them alone.

The channel's list of plugins is deleted. Destroying an `anthropic_beta_claude_tag_slack_channel` resource removes the Slack channel from Claude Tag, and that removal also takes configuration that Terraform doesn't show. The plugin list is one example of such configuration, not necessarily the only one. Open the channel in claude.ai before you destroy the resource so that you can see what is there. Removal can't be undone, and it also deletes the channel's settings, sessions, memory, and other Claude Tag data. The underlying Claude Tag API is a beta available only to Claude Enterprise organizations.